Switched-off tools and the `status` argument are left out by `registrar`, one of two pieces of plumbing that the MCP servers in Anthropic's anthropics/commerce-agents repository share; the other is the loopback bind guard. They require `mcp` and are located in `mcp_server.py`. The SDK runtimes have common plumbing as well, including a `round_closes_turn` hook, which requires `claude-agent-sdk` and is located in `agent_sdk.py`. Both files are modules of the `commerce_common` package.